Every night, the volunteer behind an astronomy club's observation planner runs a script that compares file listings to see which target notes the agent threw away. She doesn't yet trust it to remove anything permanently.

Claude Managed Agents (beta) has an audit mode for this in self-hosted sandboxes. The notes are a memory store that `EnvironmentWorker` syncs with Anthropic's copy, and its delete-propagation option accepts `"log_only"`. The worker then runs the same checks as the default `"enabled"` mode, which deletes once a later sync confirms a file is still gone, but it only logs what it would delete from the store.

Set `memory_sync_deletions="log_only"` in Python, `memorySyncDeletions: "log_only"` in TypeScript, or `MemorySyncDeletions: environments.MemorySyncDeletionsLogOnly` in Go. Uploads and downloads carry on unchanged. When the logged entries look right, she can switch to `"enabled"`.